**Where's the switch for async tools on a Managed Agents session in Rust?**

It is a method on the session parameters. In the Claude API's Rust SDK, chain `.async_tools(...)` onto `SessionCreateParams` after `.build()`, and pass it `BetaManagedAgentsSessionAsyncToolsParams::enabled()`:

```rust
use anthropic::types::beta::sessions::{
    BetaManagedAgentsSessionAsyncToolsParams, SessionCreateParams,
};

let params = SessionCreateParams::builder()
    .agent(&agent_id)
    .environment_id(&environment_id)
    .build()
    .async_tools(BetaManagedAgentsSessionAsyncToolsParams::enabled());
let session = client.beta().sessions().create(params).await?;
```

Both types are imported from `anthropic::types::beta::sessions`. The `agent_id` and `environment_id` values identify an agent and an environment that already exist. Managed Agents methods live under `client.beta()` and send the beta header on their own, so you add no header for this call.